**Q: I'd like Claude accounts ready before people ever sign in, and gone when they leave. Which option does that?**

SCIM directory sync does both. It provisions and deprovisions Claude or Claude Console users from assignments in your Identity Provider (IdP), with no first login required. It is available for Enterprise plans and for Console organizations with their own parent organization or an Enterprise parent, but not for Team plans.

Without group mappings, SCIM has a wide reach: everyone assigned to your Anthropic IdP app is provisioned to all organizations joined to your parent organization. Roles and seat types are still changed manually in that configuration. Removal is automatic, so taking a user out of the IdP app removes them from Claude or Console.